Almost everywhere, a Claude cost search over model tiers and effort levels follows a single path that never climbs to a higher tier. It forks in one situation: a tier missed the eval's quality floor, then cleared it at more effort, and the tier beneath has cells projected cheaper than that passing cell, so the smaller model working hard gets tested against the smarter one barely trying. It climbs in one situation as well. The model × effort cost walk calls the fork an overlap probe and the climb the extension trigger.